**Q: I've always designed my Claude Code workflows on the assumption that only the main session can launch sub-agents, and that a sub-agent can't delegate further. Still true?**

That assumption is out of date. Claude Code 2.1.172, released on June 10, 2026, changed the behavior so that sub-agents can spawn sub-agents of their own. An agent that the main session hands work to can pass part of that work to another agent beneath it. The nesting has a ceiling: that release allowed up to 5 levels deep, so plan any delegation chain to stay within five. Run `claude --version` to confirm that your installation is 2.1.172 or newer before you rely on nested sub-agents.